An attractive slide deck from an unknown sender lands in Helen's inbox, and she thinks of opening it and asking Claude to restyle it for her charity's donor evening. The slides look harmless when she flips through them.

Claude for PowerPoint, the add-in that lets Claude build and edit slides inside PowerPoint, should be used only with trusted files. A file from an external source can hold hidden instructions, known as prompt injections, which try to trick Claude into actions the user never intended. Such instructions can manipulate the add-in into extracting data, modifying records, or performing destructive actions. Since they are hidden, slides that look clean don't establish that a file is safe. Helen doesn't know who made this deck, so she should keep the add-in away from it and describe the look she wants in a presentation she trusts.